**Q: I've written token refresh timers before and they're always fiddly. If I follow the Zoom plugin's S2S OAuth with Redis pattern, I assume I still have to write one, plus something to delete stale tokens?**

You don't have to write either. The Server-to-Server OAuth with Redis example in the partner-built Zoom plugin (anthropics/knowledge-work-plugins) describes its token management as automatic, with "No manual refresh logic". The access token is stored in Redis with a TTL (time to live), and the token auto-refreshes when that TTL expires: the `tokenCheck` middleware finds no cached token on the next protected request, requests a new one from Zoom and caches it. Cleanup comes from the same mechanism. Expiration is TTL-based, so Redis handles removing the cached token.